**Q: I ran `/team-onboarding` in Claude Code and it wrote a guide. How do I get that to my teammates? Does it work on Pro?**

The sharing step is handled by a built-in tool named `ShareOnboardingGuide`. Once the guide has been written, `/team-onboarding` calls that tool, which uploads the `ONBOARDING.md` file and returns a share link. Your teammates can open that link in Claude Code, so passing the link along is how the guide reaches them. As for plans, `ShareOnboardingGuide` is available to claude.ai subscribers on Team and Enterprise plans. Pro is not among those, so you would need a Team or Enterprise subscription to get the link.